**Appending another beta to a Claude CLI command**

A Claude Platform CLI command already enables one experimental feature, `feature1`, and now needs `feature2` as well. Two edits are valid. One extends the existing value with a comma, and the other leaves it alone and adds the flag a second time. Both edits involve the CLI's `--beta` flag, and the finished options read as one of the following:

```
--beta feature1 --beta feature2
--beta feature1,feature2
```